A review of a pull request for a library's catalog-tagging job turns up one untouched line. The client has been switched from Claude Models on Google Cloud (Anthropic managed) to Claude Models on Google Cloud (Google managed), but the string that names Claude Haiku 4.5 is the same as before.

That string needs an edit. For models earlier than Claude 4.6, the Google managed offering writes the ID with `@` in front of the snapshot date, where the Anthropic managed ID has a hyphen:

```text
claude-haiku-4-5-20251001   (Anthropic managed)
claude-haiku-4-5@20251001   (Google managed)
```

Only the hyphen directly before the date changes; the ones inside `claude-haiku-4-5` stay. The rule doesn't reach Claude 4.6 and later models, whose Google managed IDs, such as `claude-sonnet-4-6`, carry no date.